**`cargo add tokio --features time` for Claude batch polling**

`cargo add tokio --features time` adds tokio to a Rust project with its `time` feature turned on. A program that uses the Message Batches API through the Claude API Rust SDK needs that feature for `tokio::time::sleep`, the call that pauses between status checks on a batch.

```bash
cargo add tokio --features time
```

```rust
tokio::time::sleep(std::time::Duration::from_secs(60)).await;
batch = batches.retrieve(&batch.id).await?;
```